A finance analyst, Wei, is building a dashboard that puts spending next to the timeline of each session. She tries to join the cost numbers to the timeline on `trace_id`, and the join comes back empty.

In the OpenTelemetry export of Claude Desktop on third-party (3P), metrics don't carry trace context. Trace-based correlation therefore covers traces and events only. To tie a metric such as `claude_code.cost.usage` to a session, Wei uses the `session.id` attribute instead.

Her dashboard has a second thing to allow for. Trace export, which is off unless `otlpTracesEnabled` is `true`, uses Claude Code's session-tracing beta, and the span structure may change while the feature is in beta. Queries that depend on how spans are laid out may need revising after such a change.